**Putting a hard time limit on a custom Managed Agents poller**

*I have a hand-written Python loop that polls Claude Managed Agents (beta) session events over HTTP. I need it to give up after a fixed amount of real time. What should enforce that?*

Your own code has to enforce it, and there are two ways. The first is to track `time.monotonic()` at the level of the loop: record the start, compare the elapsed time with your limit as the loop runs, and bail out explicitly once it is exceeded. The second, for async code, is to wrap the call with `asyncio.wait_for()`.

HTTP client settings won't give you this wall-clock deadline. The read timeouts in `requests` (`timeout=(5, 60)`) and `httpx` (`httpx.Timeout(120)`) are per-chunk and restart on every byte received, so a trickling response can block forever.